A platform engineer at a logistics company has one restart policy that brings back every process that stops. She plans to apply it to all the machines that run her team's Claude Code cloud sessions, including a few on-demand runners.

Those on-demand runners need an exception. Claude Code self-hosted environments, in public beta on Team and Enterprise plans, run cloud sessions on runners that an organization deploys inside its own network. The usual rule is to have a supervisor restart a runner whenever it exits. An on-demand runner is different because its work order is single-use, so it must not be restarted after it exits.

She should keep automatic restarts for her other runners and leave the on-demand runners out of that policy, so that nothing starts one again once its process has ended.